**Q: So my Mac app joins and starts Zoom meetings fine now. I've been guessing that I need to write my own handling for when someone leaves or the meeting finishes. Is that actually expected?**

Yes, it is. The macOS Join/Start Pattern in the Zoom plugin, found in Anthropic's knowledge-work-plugins repository, includes this guardrail for Meeting SDK apps: "Explicitly handle leave/end transitions for cleanup."

Two transitions are named there, leave and end, and the stated purpose of handling them is cleanup. The numbered steps of the pattern's join (attendee) and start (host) flows deal with getting into a meeting, while this guardrail deals with getting out of one. It sits alongside two others in the same list: keep the SDK secret off the client, and validate delegate callbacks under both default and custom UI.